**Research in Claude**

Research is an option in Claude's + menu, available on paid plans. It runs many searches and returns one brief with citations. A run takes minutes, so Research is best saved for big questions. A user unsure whether it fits can ask Claude directly, for example: "What does Research do, and when would I use it instead of web search?"